**Q: Brainlabs keeps the master copy of its Claude Cowork skills in GitHub, right?**

Not quite. GitHub is part of the process, but the Notion page stays the source of truth. The media agency made Notion the home of its org-wide library of skills, the custom extensions to Claude that its employees write. It needed an authoring layer that strategists, planners and creative leads could actually use, and Notion was where the company's knowledge base, meeting notes and team workflows already sat. Employees store skills directly inside Notion, and non-developers can use the repository directly. Notion then packages each skill and pushes it to GitHub for revision, according to Anthropic's case study on Brainlabs.